# Questions and Answers: How Example Plugin Commands Set Expectations

These answers concern four example Claude Code slash commands in the command-development skill of the plugin-dev plugin (anthropics/claude-plugins-official).

**How does the review command rank its findings?**
The last phase of `commands/complete-review.md` requests action items in three tiers: critical issues (must fix), important improvements (should fix) and nice-to-have enhancements (could fix). Specific file locations and suggested changes go with each item.

**What does the build command do when its validations pass?**
For that case, `commands/build-env.md` loads the configuration for the environment given as the argument `$1`, runs two scripts, and says "Report build status and any issues." `${CLAUDE_PLUGIN_ROOT}` provides the portable path to plugin files.

```markdown
@${CLAUDE_PLUGIN_ROOT}/config/$1.json
!`bash ${CLAUDE_PLUGIN_ROOT}/scripts/build.sh $1 2>&1`
!`bash ${CLAUDE_PLUGIN_ROOT}/scripts/validate-build.sh $1 2>&1`
```

**What does it ask for when validations fail?**
Claude is told to identify the failed validation, supply expected values or locations, propose corrective actions and document troubleshooting steps. This illustrates graceful failure handling with helpful error messages.

**Are pass criteria the same in every environment?**
In `commands/run-checks.md` they differ. Production requires that all checks pass with zero critical issues. Staging tolerates warnings but no critical issues. Development concentrates on blocking issues only. The command finishes by asking for a status report and a recommendation to proceed or block.

**Does a command describe the skill it relies on?**
`commands/document-api.md` does so for the api-documentation-standards skill, stating that it provides standard documentation templates, API documentation best practices, common patterns for the codebase and quality validation criteria. The example's key features are invoking the skill by name, documenting its purpose, clear expectations and leveraging skill knowledge.